Financial services, healthcare, employment, education and critical infrastructure are the sectors listed when Anthropic's AI governance counsel plugin turns to sector regulation during setup. Claude's instruction is to learn the company's sector and look up AI guidance specific to it from the relevant regulator or regulators. State law is handled in a similar way: once the user says which US states the company operates in, Claude researches three kinds of law in each (AI, biometrics and automated-decision), whether current or pending. Both prompts belong to the cold-start-interview skill of ai-governance-legal, in the claude-for-legal repository.